Real-time threat detection and automated response for enterprise security teams is the job of an AI-native protection platform built by the North American cybersecurity startup Artemis. The company works on the Claude Platform, with AWS as partner. According to Anthropic's case study, the startup integrated Claude deeply, from the reasoning inside its security agents to the engineering work through which Artemis builds those agents and keeps them maintained.